**Can I find out who made a particular API key?**

We've got a pile of keys in our organization and nobody remembers where some came from. Does the Claude API record that?

Often, yes. The `BetaAPIKey` object, returned by beta organization endpoints such as Disable API Key, has a `created_by` field with the `id` and `type` of the actor that created the key. The `type` is either `"service_account"` or `"user"`:

```json
"created_by": {
  "id": "user_01WxYzAbCdEfGhJkMnPqRsTu",
  "type": "user"
}
```

The field is `null` when the creator is not recorded. That applies to legacy keys, workload-identity-federated keys and system-created keys, so some of your keys may show no creator at all.